**Why a `claude -p` or SDK run exits 1 after an unchecked auto mode action**

A Claude Code run started with `claude -p` or through the SDK may end with exit code 1 and `is_error: true` because auto mode could not check one of its actions. Version 2.1.337, dated December 4, 2026, introduced that outcome. Anyone who does not want such runs reported as errors can opt out with an environment variable whose value must be 1:

```bash
export CLAUDE_CODE_DISABLE_UNCHECKED_ACTIONS_ERROR=1
```